**Project tags in Claude Enterprise**

A project tag is a label that a Claude Enterprise organization attaches to a claude.ai project. Its purpose is accounting: it classifies Claude Enterprise usage and cost by the codes that the organization already works with, and reports group usage and cost by those labels. The feature is in beta, and the Admin API lets an organization's own systems set the tags.

Each project tag is a pair. The first part is the tag key, the category being reported on, for example `cost_code`. The claude.ai interface calls a tag key simply a "tag". The second part is the value, the actual code within that category, for example `CC-4410`. A tag key either accepts any valid value or accepts only the values on a list that it keeps.

One project can carry several project tags, but it holds one value for each tag key. A project named Contract review could have `cost_code` set to `CC-4410` and `team` set to `legal` together, because those are two different keys. It could not hold two `cost_code` values at once.

Reports work by choosing a tag key and adding up. When a report is grouped by `cost_code`, every project that shares a value contributes to a single total for that value. Timing matters as well: usage is credited to whichever value the project had at the moment the usage occurred.